**I just joined a corporate strategy team and a colleague mentioned the CB Insights plugin for Claude. What kind of work is it actually supposed to help with?**

According to its Claude marketplace listing, the CB Insights plugin lets Claude act as a "private markets research agent," and the listing names four jobs for that role. Claude can source companies, build market maps, draft investment memos and monitor competitors. All four, the listing says, are powered by CB Insights' predictive intelligence. Corporate strategists seeking acquisition targets are one of the audiences that the listing names, so your team fits the intended use. The stated aim is to identify and analyze relevant, high-potential private companies.